Better-informed decisions about AI system design, judgement about model outputs, and skills that carry over to future AI systems are three outcomes an Anthropic Cookbook is supposed to leave with its users. A notebook reaches them by fixing the immediate problem while also teaching the principles behind the fix, which lets people see when and how to adapt it. This standard appears under "What Makes a Good Cookbook" in the cookbook-audit skill of the anthropics/claude-cookbooks repository.